Account IDs, project numbers, or subscription IDs: which you send to your Anthropic account team depends on where you split eligible from ineligible customer traffic for zero data retention (ZDR) on the models your terms cover. Project numbers, each labeled with the group it serves, come from running one Google Cloud project per group on Claude Models on Google Cloud (Google managed). Subscription IDs come from one Azure subscription per group on Microsoft Foundry, where eligible customers need a subscription with Legacy ZDR. Account IDs come from one AWS account per group on Amazon Bedrock.